# Choosing a Claude Academy Course for Claude Platform Work

The right Claude Academy course depends on what a developer wants to build and where Claude will be used. Four common situations follow.

**You have never called the Claude API.** Take Claude Platform 101. Its 13 lessons and single quiz fit into about 1.5 hours. The course begins with your first API call and shows how to build on the Claude Platform so that Claude can become part of your product.

**You want to write an MCP server or client.** MCP stands for Model Context Protocol. Introduction to Model Context Protocol teaches building both servers and clients from scratch, and it uses the Python SDK. Set aside about 1 hour for 10 lessons and 1 quiz.

**You want more MCP than the introduction gives.** Claude Academy has a second course on the protocol, "Model Context Protocol: Advanced topics". It is slightly longer by lesson count than the introductory course, at 11 lessons, and it also has 1 quiz.

**You use Claude with a cloud provider.** Two courses address this, one for each provider. Pick "Claude with Amazon Bedrock" for Amazon Bedrock or "Claude on Google Cloud" for Google Cloud. Both are large compared with the other courses above.

| Need | Course | Lessons | Quizzes |
|---|---|---|---|
| First API call | Claude Platform 101 | 13 | 1 |
| MCP servers and clients in Python | Introduction to Model Context Protocol | 10 | 1 |
| Advanced MCP | Model Context Protocol: Advanced topics | 11 | 1 |
| Amazon Bedrock | Claude with Amazon Bedrock | 65 | 8 |
| Google Cloud | Claude on Google Cloud | 66 | 9 |